A job-board team uses Java to have Claude pull fields from pasted job ads. The schema is generated at runtime, so no matching class exists, and the developer wants a generic JSON tree she can walk to fill search filters.

Her request relies on structured outputs, where the Claude API returns JSON that conforms to the raw schema she sent. That JSON sits in the response's text content block. With the Claude Java SDK, she streams the content, keeps the text blocks, takes the first, and parses its string into a Jackson `JsonNode`:

```java
import com.fasterxml.jackson.databind.JsonNode;
import com.fasterxml.jackson.databind.ObjectMapper;

// createParams is a MessageCreateParams with the schema set through .outputConfig(...)
String json = client.messages().create(createParams).content().stream()
    .flatMap(contentBlock -> contentBlock.text().stream())
    .findFirst()
    .orElseThrow()
    .text();

JsonNode job = new ObjectMapper().readTree(json);
IO.println(job);
```

If the response holds no text block, `.orElseThrow()` raises an exception before `readTree(json)` runs.